**Where do my own reminders go if the user's words share the tool-result turn?**

*Running an agent on Claude Haiku 5.5. I'd like to concatenate our harness reminder with the user's interjection to keep things tidy. Any downside, including for replayed thinking?*

Keep them apart. On Claude Sonnet 5.5 and Claude Haiku 5.5, a harness notice and the user's words should never share a block. Append in this order:

1. The `user` message, with its `tool_result` blocks followed by a `text` block holding the user's words.
2. A separate mid-conversation system message (`role: "system"`) carrying the notice.

The preserved-thinking check, which verifies that the conversation before a replayed `thinking` block is unchanged, is unaffected by this choice, since both forms only append. On Claude Sonnet 5.5, avoid sending a reminder after every tool result, because the model can ignore them.